An administrator of a Claude Enterprise organization who wants a quick look at its plugin marketplaces from a terminal needs one short curl command, with no body and no query parameters:

```bash
curl https://api.anthropic.com/v1/organizations/plugin_marketplaces -H 'anthropic-version: 2026-10-21' -H "Authorization: Bearer $ANTHROPIC_API_KEY"
```

Here `$ANTHROPIC_API_KEY` holds a credential that the endpoint accepts, such as an Admin API key with the `read:plugins` scope. The command is a minimal call to the Claude API's List Plugin Marketplaces endpoint. The Plugins API that it belongs to excludes Claude Platform (Claude Console) organizations and any organization with HIPAA readiness enabled.